Keeping only selected blocks from each response is a mistake in a loop that reassembles `messages` by hand around the `anthropic` Python SDK's tool runner, `client.beta.messages.tool_runner()`, once server-side compaction is on. This is worth checking after enabling the beta `compact-2026-01-12` with a `compact_20260112` edit. The rebuilt conversation has to include the compaction blocks together with everything else the response returned, so the value to append is the full `message.content`.